**Q: I design multi-agent systems. What architecture was AIG considering for underwriting, and where do people fit in?**

According to Anthropic's case study on AIG, the insurer was exploring teams of purpose-built agents, built and deployed with Anthropic's help, that could amplify what its underwriting teams can do. One scenario under consideration divides the work among four agents. One takes in submissions and extracts data, another checks risk against underwriting guidelines, and a third benchmarks pricing against portfolio targets. A collaboration agent then pulls their work together. Underwriters would oversee every decision. The case study presents this as an area of exploration for AIG and does not describe it as a deployed system.